An operations engineer finds a strange row in his usage dashboard: an agent job that clearly did plenty of work is logged at zero tokens and zero dollars. Another job has no row at all. Both jobs run on the Claude Agent SDK, and both lost their Claude Code process midway.

These are the two ways a process crash appears. The call either ends without any final result message, or it ends with a result whose subtype is `error_during_execution` and whose `usage`, `total_cost_usd`, and `modelUsage` may all be zeroed.

His logger should not treat that zero as the real spend, and it should not depend on a final result arriving. Totals have to be rebuilt from messages received before the crash: an earlier turn's result if a usable one exists, and otherwise the `usage` on assistant messages, which recovers only main-loop input and cache tokens.